**Switching modes on Windows, Web Search on Vertex, ignored files in VS Code**

Including .gitignored files in VS Code file searches is governed by a Claude Code configuration named `respectGitIgnore`, whose default is true. Switching modes in the Windows native installation uses shift+tab, which replaced alt+m. Vertex users have Web Search, limited to supported models. These three items make up the release notes of Claude Code 2.0.31.